**"The path to an AI-native SDLC" on what agents need from a codebase**

In "The path to an AI-native SDLC," a December 2026 article about AI in the software development lifecycle, Anthropic names two things that agents need in order to read and check a codebase. The first is context about the code. The second is deterministic checks, which show whether the agent's work is correct; tests and lint rules are the examples given. The article adds that a team should pick its approach according to the type of codebase it has.